`map[string]respjson.Field` is the type of `JSON.ExtraFields` on response structs in the Anthropic Go SDK, the Go library for the Claude API. Each string key names a response property that the struct doesn't define, and each value is a `respjson.Field` for that property. Calling `Raw()` on a value returns the property's raw JSON as a string.

```go
// message is a response struct, such as the result of client.Messages.New()
field := message.JSON.ExtraFields["my_field"] // a respjson.Field
fmt.Println(field.Raw())
```